**Q: Is fine-tuning Claude 3 Haiku purely about teaching it new knowledge? I assumed it does nothing for output format.**

Format is one of the benefits Anthropic listed, so that assumption is wrong. In the July 10, 2024 announcement of fine-tuning in Amazon Bedrock, Anthropic said a fine-tuned Claude 3 Haiku can generate consistently structured, brand-aligned outputs tailored to your exact specifications. Its examples were standardized reports and custom schemas. Anthropic presented this consistency as a way of ensuring compliance with regulatory requirements and internal protocols. Acquiring specialized business knowledge is a benefit too, alongside the formatting control.